Suppose an application uploads a file to Claude Platform, points to it from a message, and wants the file to expire. Upload, download and referencing in messages all belong to one feature of the Claude API, the Files API. For the lifetime question, the name to remember is `expires_in_seconds`, which is the Files API parameter governing file expiration.